A game studio's tools engineer works on Windows and wrote two plugin entries for the studio's Claude Code marketplace. One reaches a sibling folder through `../shared/linter`, and the other has `./plugins\formatter` copied from his file explorer. The first entry fails validation, and the artists on Macs report that the second is refused.

Both problems come from Claude Code's rules for relative plugin source paths in `marketplace.json`. Any path that contains `..` fails validation, so the linter should be a directory inside the marketplace, reached without going upward. On macOS and Linux, Claude Code also refuses an entry path with a backslash anywhere after the leading `./`. Forward slashes solve the second entry:

```json
{ "name": "formatter", "source": "./plugins/formatter" }
```